**Timeline: one `run_linter` call from pause to result in Claude Managed Agents**

An agent in Claude Managed Agents (beta header `managed-agents-2026-04-01`) has a custom tool named `run_linter`. A custom tool is one that the client application executes. A developer is watching the session and working over raw HTTP. Both request bodies below go to `POST https://api.anthropic.com/v1/sessions/$SESSION_ID/events`.

**First, the call pauses.** An `agent.custom_tool_use` event arrives with the `id` `sevt_abc123` and `"evaluated_permission": "ask"`. The call waits for an answer.

**Second, the developer decides.** She looks at the call and approves it. The other valid value for `result` is `deny`, which is the answer to give when no one is attending the run. The confirmation names the paused event's `id` in `tool_use_id`.

```json
{
  "events": [
    {
      "type": "user.tool_confirmation",
      "tool_use_id": "sevt_abc123",
      "result": "allow"
    }
  ]
}
```

**Third, the client runs the linter.** The `allow` answer granted permission and executed nothing. An approved custom tool call remains the client's job.

**Fourth, the output goes back.** The client wraps the linter's report in a text block and sends a `user.custom_tool_result` event.

```json
{
  "events": [
    {
      "type": "user.custom_tool_result",
      "custom_tool_use_id": "sevt_abc123",
      "content": [{ "type": "text", "text": "No linting errors found." }]
    }
  ]
}
```

Compare the keys in the two bodies. Each reply points at the call through an event ID that starts with `sevt_`, but the confirmation spells the field `tool_use_id` and the result spells it `custom_tool_use_id`.